# Troubleshooting: requests to a model fail in a Legacy ZDR workspace

**Symptom.** A workspace on Legacy ZDR (Zero Data Retention) sends requests to a Claude model that requires data retention, and the requests fail.

**Cause.** Legacy ZDR workspaces can call a model with a data retention requirement only when Anthropic has authorized the organization to use that model under Legacy ZDR. Without the authorization, the requests fail.

**Fix 1: send the traffic from an EFS workspace.** Enterprise Frontier Safeguards (EFS), currently in beta, is ZDR for eligible organizations using Claude's most capable models, with Sealed Safety Data going to customer-owned storage. On Claude Platform, turning on EFS for one workspace leaves your other workspaces unchanged, Legacy ZDR ones included. On Claude Platform on AWS and on Claude Models on Google Cloud (Anthropic managed), an organization with Legacy ZDR creates a new workspace and picks **Enterprise Frontier Safeguards** as part of creating it.

**Fix 2: send the traffic from a workspace on Anthropic-managed storage.** This route also works, with a different retention outcome. Anthropic stores the workspace's prompts and responses as encrypted copies, and for that reason the workspace does not count as being on EFS.

**Related check: the Cyber Verification Program.** Legacy ZDR has a separate condition here. Using the program from Legacy ZDR takes a data retention exemption that covers the program. With EFS, the program is usable on some platforms.